A volunteer maintaining a marathon results website asks an agent to review her timing code. The report discusses a tiny Fibonacci function that she never wrote.

She is running Anthropic's orchestration mode example for the Claude API (Python SDK) with the environment variable `DOC_TEST_MODE` set. That switch serves an automated test harness: bash gets a temporary directory holding a small `sample.py` fixture, removed on exit. It should stay unset for real use. Without it, the `else` branch picks the working directory:

```python
else:
    WORK_DIR = os.getcwd()
```

`WORK_DIR` is passed as `cwd` to every bash command, so commands run wherever the example was launched. To point it at the marathon site, she unsets the variable and starts the example from that project's directory. The commands are not sandboxed, and they run with the permissions of the process that launched the example.